**When a `UserPromptSubmit` hook times out**

A `UserPromptSubmit` hook in Claude Code of the command, HTTP, or MCP tool type is canceled when it hits its timeout. Its output is discarded, `additionalContext` included, and the prompt goes on to Claude without that context. The transcript shows a notice that names the hook and the timeout that fired and says the output was discarded. Setting `onFailure: "block"` changes the outcome so the prompt is blocked instead. A command hook run with `async: true` is the exception to this cancellation behavior.